**The fourth dismissed dialog becomes a number**

Only three dismissed native dialogs get individual lines in what Claude reads; beyond that, the SDK gives a count of the rest. A driver for the beta browser toolset (Python and TypeScript SDKs) still adds one entry per dialog to `state_changes` in its state report. Check each message first, because the SDK doesn't hide local paths there. The entry is `anthropic.tools.browser.BetaDialogDismissed(kind=..., message=...)`, or `{ type: "dialog_dismissed", kind, message }` in TypeScript.